A parks department's reservation system lets Claude look up, create and cancel campsite bookings. Leon, the administrator, wants rangers to have lookups but never cancellations, so he simply left the cancel action out of his setup. A ranger reports that Claude can still cancel.

Omission does not block anything. A Claude for Government connector links Claude to the system's MCP server, and its **Tool policy** gives each of the server's tools one of three states: switched on, switched off, or unlisted. An unlisted tool has no rule from the organization. On Claude Desktop, a tool that is switched off is blocked, so Claude cannot use it. Leon edits the connector on the **Connectors** card, lists the cancel tool and switches it off. A connector with any tool switched off cannot be delivered to the Claude for Microsoft 365 add-in.